`claudeServerToolActivity(for:)`, which looks up the server tool call behind a response segment in the beta Claude for Foundation Models Swift package, can return a call that has no `outcome`. This happens when the model also calls one of your client-side tools in that turn and the server tool's result arrives in a later response. In that case only `session.transcript.claudeServerToolActivities` pairs the call with its result.